**Q: Our people can sign in to Claude Code with some other organization's credentials and skip our settings. How do we limit which orgs they can reach?**

Use Tenant Restrictions, which enforce access control at the network level. They let administrators restrict which organizations users can access with the credentials that the Claude Code client supplies. This matters because server-managed settings, the policy a Claude for Teams or Claude for Enterprise organization configures in the claude.ai console, aren't delivered to accounts outside the managed organization. The Claude Help Center article "Enforce network-level access control with Tenant Restrictions" covers the feature.